# How to place common @Claude settings at the right level

These steps follow the `config-guide` skill of the claude-tag-troubleshoot plugin (GitHub repository anthropics/claude-tag-plugins). They use agent scopes, which are agent overlays bound to a specific Slack surface. A workspace agent scope applies to every channel in one Slack workspace, and a channel agent scope applies to exactly one channel. Both sit beneath the org-level agent in the inheritance chain.

**Give one channel its own GitHub repos**

1. Set the default GitHub repos on that channel's agent scope.
2. List every repo that the channel should have by default. Repos are resolved first-non-empty, so setting any repos replaces the parent's list entirely.
3. Leave the field empty on any scope that should keep inheriting its parent's list.

**Make a skill or plugin available everywhere**

1. Add it to the org-level agent, or to an identity profile bound at org scope.
2. Make no changes to the workspace and channel agent scopes. Children inherit the skill or plugin automatically.

**Check before trying to take something away**

A child agent scope cannot remove a skill, plugin or instruction that a parent provides. Skills and plugins combine by union, custom instructions combine by concatenation, and both operations only add. A plugin on the org-level agent therefore stays in place for a channel whatever that channel's agent scope lists.

The first and third tasks differ because the fields follow different rules. A channel can fully override its parent's repo list, yet it has no such override for skills, plugins or custom instructions.